# Architecture Memo: Which AWS Route for the Retail Help Assistant?

**To:** Platform team
**Subject:** Hosting Claude for shoppers who write in German, Italian, Indonesian and Bengali

**Number of bots.** We need one. A single customer support chatbot built on Claude can serve customers in many languages, so four markets do not require four deployments. When a shopper picks a language at runtime, we interpolate that choice into the system prompt.

**The AWS choices.** Multilingual support, which is Claude's ability to work across languages, is offered on three AWS routes, and the APIs listed for it are not identical:

- Claude Platform on AWS: Messages API and Managed Agents.
- Amazon Bedrock: Messages API only.
- Amazon Bedrock (bedrock-runtime): Messages API only.

All Claude models are covered on each route.

**If we build on the Messages API.** Any of the three routes works. This API also keeps the most doors open elsewhere, because multilingual support is Available through it on seven platforms. Besides the three AWS routes, those are the Claude API, Microsoft Foundry, Claude Models on Google Cloud (Anthropic managed) and Claude Models on Google Cloud (Google managed).

**If we build on Managed Agents.** Claude Platform on AWS is the one AWS route with that listing. Across all vendors, multilingual support through Managed Agents is Available for all models in three places: Claude Platform on AWS, the Claude API, and Claude Models on Google Cloud (Anthropic managed).

**Recommendation.** Settle the API question first. Choosing Managed Agents points us to Claude Platform on AWS, while choosing the Messages API leaves both Bedrock routes in play as well.